**Q: Why is my output token count so much bigger than the document Claude Fable 5.1 actually delivered? I'm running at `xhigh` effort.**

The model may have written much of the document twice. At `xhigh` effort, and especially at `max`, Claude Fable 5.1 can think for longer before its reply begins. When one request asks for a long deliverable, such as a full rewrite of a long document, it might draft a large part of that deliverable in its thinking and then produce it again as the reply.

That repetition has two effects: more output tokens and a longer wait. The simplest response is to run such requests at `high` effort, the recommended starting point, and use `xhigh` or `max` only where you've measured a quality gain.